A product manager at a fintech startup has a week of engineering time and must choose between polishing prompt wording and building tests that catch wrong answers. The Kepler team, which runs Kepler Finance on Claude, puts testing first. Its best practice "Invest in evaluation before prompts," from Anthropic's April 30, 2026 article, says to build automated pipelines that test Claude's output against known-correct answers at every stage. Each stage should be tested independently, and the full pipeline should also be tested end-to-end. The team's reason concerns regressions, changes that make results worse without anyone noticing: "In finance, a silent regression is how you lose a client permanently." Kepler itself tests every prompt change, model upgrade and context modification against thousands of cases before production.